External github.com entries in the anthropics/claude-plugins-community plugin marketplace point at repositories and owners that can be renamed, transferred, deleted or re-registered. Checking, across the entire corpus, that those sources are still available and that their owners can be verified is the job of the `owner-liveness-sweep` action. No marketplace edit and no entry removal ever comes from it, because it only reports: its findings appear in the step summary and in a findings JSON.